Every failed request in Rafael's admin tool logs nothing but a status number. When an edit to one of his nonprofit's trusted identity providers returns 403, he cannot tell which failure he has hit.

The tool calls Update Federation Issuer, the beta Claude API endpoint `POST /v1/organizations/federation_issuers/{federation_issuer_id}`, which partially updates a federation issuer (a registered external OIDC provider). Like any method, it can return the general HTTP errors. It also has a specific code: `sandbox_egress_restricted`, returned with HTTP status 403. The code appears in the response body as the value of `error.details.error_code`.

Rafael changes the tool to parse the body and log that field next to the status, so a `sandbox_egress_restricted` response is recognizable. He keeps handling the endpoint's other cases too: 400 for an archived issuer and 409 for a duplicate `name`. The call needs an `org:admin` OAuth access token and refuses Admin API keys.